Writers on a fiction platform sometimes see a blank panel after waiting for a long chapter draft. The developer logs the last response and finds that `content` is an empty list. With Resumable Messages, a beta on the Claude API for turns that span several requests, `content` holds complete blocks only. If the last response stops inside a block, that block is left out, and `content` can be empty.

The unfinished text can still be displayed, provided that the stop is not a `refusal`. Read it from `incomplete_content`, or from the stream events of that block. An item in that field looks like this:

```json
"incomplete_content": [{ "type": "incomplete_text", "text": "An ind", "citations": null }]
```

The field is for information only, so its items are shown to the writer and never sent back in `messages`.